# Questions from a team shipping a terminal coding agent on Claude Managed Agents

The team's command-line agent is called Forgehand, and it runs on Claude Managed Agents (beta). These are the branding questions that came up while the team designed its startup screen.

**Can we tell users that Claude is behind Forgehand?**
Yes. A partner with an existing agent name may use "{YourAgentName} Powered by Claude", which here gives "Forgehand Powered by Claude".

**It writes code with Claude. Can we call it "Claude Code Agent"?**
No. That name is not allowed for a partner product, and the same is true of "Claude Code", "Claude Cowork" and "Claude Cowork Agent".

**We want a startup banner drawn in text characters. What should we avoid?**
Avoid ASCII art that carries Claude Code branding. The restriction also covers visual elements that mimic Claude Code, so copying its look and swapping in the Forgehand name does not solve the problem.

**Would a resemblance to a different Anthropic product be acceptable?**
It would not. Forgehand should maintain its own branding and should not appear to be Claude Code, Claude Cowork or any other product from Anthropic.

**Our banner design feels borderline. Who can answer?**
Branding compliance questions go to the Anthropic sales team, which can be reached at https://www.anthropic.com/contact-sales.